Before installing anything new, Tomasz, a freelance web developer, likes to know whether it makes network calls of its own and where his inputs might travel. He is looking at SEO Toolkit & AI Visibility - Automations.app, a plugin in the Claude marketplace on claude.com.

The plugin's listing addresses this directly. It describes the plugin as "Instruction-only, no built-in network client or telemetry." By that account, the package itself includes neither a component for making network requests nor usage reporting.

The listing attaches two cautions. First, the user's AI host may process inputs remotely. Second, optional authorized tools may send queries, URLs or report parameters to selected providers. So Tomasz should not read "instruction-only" as a promise that his inputs stay on his machine: the AI host may handle them remotely, and an optional tool he authorizes may pass those three kinds of data to a provider.